With a meeting about to start, Bartek has linked only half of his construction firm's directory groups to Claude roles. He is tempted to save his progress and finish the site managers and estimators after lunch.

Saving now would remove those people. His firm uses SCIM provisioning on the Claude Enterprise plan, which syncs members and groups from an identity provider, and he is enabling group mapping, which enforces members' roles and seat tiers. Any member who is not included in a role group mapping is removed from the organization. If Bartek also enables seat tier mapping, any member who is not in a seat tier group mapping is removed as well. The correct approach is to finish assigning all groups before saving. When he does save, the admin console previews how many members will be removed, and he can cancel if the number looks wrong.